AI Fluency for Builders is a Claude Academy course aimed at builders, a group it defines as product people, engineers and makers. It develops practical skills for collaborating with AI so that learners increase their impact and efficiency. The course pairs that gain with ownership: a builder who works with AI remains responsible for the full arc of the work, from the original problem to the shipped solution.